An interior-design app guards only the line that fetches Claude's finished reply, yet a `ValueError` keeps escaping while Claude Opus 5.6 streams a furniture list into a tool. The tool has `eager_input_streaming` on, so its input arrives as it is generated.

In the Claude API's Python SDK, unparseable tool-input JSON raises `ValueError` from the stream iterator. A guard around the final-message read alone starts too late. For a manual loop, the `try` encloses the stream:

```python
try:
    with client.messages.stream(
        model="claude-opus-5-6",
        max_tokens=64000,
        tools=tools,
        messages=messages,
    ) as stream:
        for event in stream:
            ...
        response = stream.get_final_message()
except ValueError:
    ...  # re-issue the turn, with a retry cap
```

With the beta tool runner, `client.beta.messages.tool_runner(..., stream=True)`, the `try` goes around the whole `for ... in runner` loop. API errors are not `ValueError`, so they pass through this handler.